**Q: During connector sign-up, the user comes back to our server and Claude's request has vanished. What loses it?**

Two session behaviors are worth checking when you support sign-up from your connector, the **Continue with Claude** flow in the Sign in with Claude beta.

Look at your session cookie first. If it is `SameSite=Strict`, change it to `SameSite=Lax`.

Then look at what your server does at login. If it resets the session at that point, carry Claude's request over to the new session so that it is still there when the person returns.